Omar added a history-shrinking setting to his appointment-scheduling agent last week. Requests succeed, but cost per conversation has not moved, and he suspects a bug in his code.

The likely cause is conversation size. Compaction, the beta Claude API context-management edit `{"type": "compact_20260112"}`, is meant for conversations that outgrow the context window, and its trigger has a 50K floor. A loop that stays under that floor arms the edit but never fires it. The Claude Cookbook's cost-optimization guide (August 9, 2026) showed this with a Sonnet agent at medium effort whose context peaked at about 15K. With compaction it cost $0.0505 and $0.0502 per task, against $0.0500 and $0.0494 without it. Omar should measure his loop's peak context. If it sits far below 50K, compaction cannot help, and an explicit cache breakpoint on the system block is worth testing instead.